Jonas, a sales rep, logs in to claude.ai and sees a notice that a colleague gave him a plugin for preparing call notes. He likes most of it but wants to reword one instruction to suit his territory, and he wonders whether he has to save it somewhere before it disappears.

What he received is a shared Claude plugin, sent with **Share** on a Team or Enterprise plan. Along with the notice in claude.ai, the plugin is listed among his plugins. He can view it, turn it on or off, and use it. He can't change anything in it, so the rewording is a request for the colleague who shared it.

There is nothing to save. The plugin stays in his list for as long as the colleague shares it, and it stops loading for him if he is removed from the share.